**Oracle's AIDP agent for Claude Code only does read queries, doesn't it? No writes or table maintenance?**

No, it goes well past reading. The Oracle AI Data Platform Workbench Engineer Agent plugin, made by Oracle for Claude Code, runs the lifecycle of the Spark/Delta lakehouse on Oracle AI Data Platform (AIDP). Its marketplace listing names five statements that create or change data: CREATE, INSERT, UPDATE, DELETE and MERGE. It also names OPTIMIZE and VACUUM, along with time-travel. So the plugin's stated scope includes write statements and those maintenance commands as well as turning plain English into Spark SQL.